Priya, a backend engineer, has been using Claude Code daily for a month, while most of her team ignored the rollout announcement. She wants her colleagues to try it but has no plan beyond mentioning it at lunch.

The Claude Code champion kit, a guide in the Claude Help Center, is written for someone in her position. It explains the three behaviors of a champion (sharing what you discover, being the person people ask, and growing the circle of active users) and adds a thirty-day playbook, guidance for responding to common concerns, and a quick-reference sheet she can hand to anyone. Priya does not have to complete all of it. The kit is a set of patterns that have worked across many engineering organizations, not a checklist, so she can take the parts that suit her team and set the rest aside.